**How do I know where a streamed chunk belongs in Claude's response?**

*New to streaming here. The final Messages API response has a `content` array, but I'm receiving little fragments. How do they map onto it?*

Fragments arrive in `content_block_delta` events, and each one carries two things you need. The `index` identifies the content block being updated, matching that block's position in the final `content` array. The `delta` object has its own `type`, which tells you what kind of update it is. For a text block the type is `text_delta`:

```sse
event: content_block_delta
data: {"type": "content_block_delta", "index": 0, "delta": {"type": "text_delta", "text": "ello frien"}}
```

This event adds `ello frien` to block 0. As the sample shows, a fragment can start or end in the middle of a word.